After a developer at a parking-app company split Claude spend into tokens, web search and other charges, the Python job that adds up call counts crashed trying to add `None` to an integer.

The job reads `GET /v1/organizations/analytics/cost`, part of the beta Usage and Cost Analytics API. A row's `cost` object has four fields: `amount`, `list_amount`, `currency`, and `requests`. The last one is `null` on every row as soon as `group_by[]` contains `cost_type` (a row per kind of charge) or `token_type` (a row per kind of token). To keep the counts, fetch them in a second request that omits both dimensions:

```python
import anthropic

client = anthropic.Anthropic()
span = dict(starting_at="2026-09-01T00:00:00Z", ending_at="2026-10-01T00:00:00Z")

for row in client.beta.organization.analytics.cost.list(**span, group_by=["model"]):
    print(row.group.model, row.cost.requests)

for row in client.beta.organization.analytics.cost.list(
    **span, group_by=["model", "cost_type"]
):
    print(row.group.model, row.group.cost_type, row.cost.amount)  # requests is null
```